`transcripts/`, `review-cases/`, `review-summaries/`, `review-notices/`, and `review-responses/` are the five folders that Safety Case review depends on in a customer-owned Google Cloud Storage bucket for Enterprise Frontier Safeguards (EFS, in beta on Claude Platform). They sit in your organization's folder, which is named after your Anthropic organization ID. Your team must be able to list and read the files in all five to review Safety Cases. Responding takes one more permission: creating files under `review-responses/`.